The owner of a one-person advisory practice asks for an estate brief an hour before a meeting, without having linked his client-notes system that day. He worries he'll get nothing back.

Anthropic's Claude for Financial Advisors plugin covers this in the estate-and-tax-brief skill's Connector Placeholder Convention, its rule for sources that can't be reached. If the CRM read returns `NOT CONNECTED`, Claude says: "This is where I'd pull [household]'s last meeting notes and action items from [system], but it isn't connected in this session." That sentence goes into the Since We Last Met section with a "— pending [system]" marker. Claude then carries on to Steps 2–4, which read the estate plan, the tax look-back and the accounts, and writes the brief. Had the advisor already handed over a summary or his own notes, Claude would build the recap from those instead.